The data retention requirement for Claude Fable 5.2 and Claude Mythos 5.2 is 30 days, and it applies to both models, which are Covered Models. It follows that neither model is available under legacy zero data retention, abbreviated Legacy ZDR. One exception exists: Anthropic can expressly authorize use under Legacy ZDR, and without that authorization the restriction holds.